A transcript from a session on a user's machine may be available through the Compliance API for 6 years, for an organization-defined span, or for only 30 days. Six years is the default for these local session transcripts. The organization-defined span applies when a finite custom conversation retention period has been set. The 30-day figure is the one for organizations that have HIPAA readiness enabled.